Site supervisors query a 200-page building specification through a chat tool on Claude Opus 5.5. To save work on easy questions, a router rewrites the request's top-level `output_config` before each call, flipping between `high` and `low`. The long cached specification now gets reused far less often than expected.

The flipping is a likely cause: changing the top-level effort value between requests can invalidate all or part of the prompt cache. Per-message effort, in beta on the Claude API, is the preferred way to change the level mid-conversation. The router fixes the top-level value, sends the `mid-conversation-output-config-2026-07-01` beta header, and appends a message when the level should switch:

```json
{"role": "system", "content": [], "output_config": {"effort": "low"}}
```

Nothing before this message is altered, so the cached prefix still matches. The level remains until a later message changes it, so the router adds one only on an actual switch.